The first 20 characters of a SHA-256 hash make the IAM role names of an Enterprise Frontier Safeguards (EFS) storage stack unique to one organization id, user profile ID and bucket name, and any other value hides the roles from Anthropic. For a bucket with no user profile ID, the Claude Console's value works, or this shorter form, shown for a Mac lacking `sha256sum`:

```bash
printf %s 'anthropic-efs:<OrganizationId>/<BucketName>' | shasum -a 256 | cut -c1-20
```

With a profile, computing it is mandatory, with `:<UserProfileId>` inserted before the slash. The lower-case hex result is the CloudFormation parameter `RoleDigest`.